A person who moves between Claude Code, Claude Desktop, Claude Mobile and Claude on the web sees flagged requests handled the same way in each, and the same holds in Claude Cowork, Claude Design, Claude Science, Claude Tag and Claude for Microsoft 365. Developers calling the Claude API get different behavior. For Claude Sonnet 5.5 and Claude Sonnet 5.6, the shared behavior across those nine products is automatic model switching, the fallback to another model when safeguards flag a request.